**Our orchestrator hard-kills containers that run too long. They're throwaway sandboxes for self-hosted Claude Managed Agents, so that's harmless, right?**

Not when the session has memory stores attached. The agent's memory changes live on the container's disk until the `EnvironmentWorker` uploads them, and a killed worker runs no teardown at all, so unsynced edits are lost with the sandbox.

End the container with a signal that its entrypoint converts into cancellation: cancelling the task in Python, aborting the `signal` in TypeScript or cancelling the context in Go. A cancelled worker skips the final sync but still uploads changed files before exiting. Have the orchestrator send SIGTERM first and wait at least 30 seconds before any hard kill. The worker doesn't register signal handlers itself, so the entrypoint has to.